The AirOps AI Marketing Platform, a Claude-powered product in the Claude Marketplace, has four uses listed by AirOps under the heading "What you can do." Users can build an AI content program, earn trusted third-party placements, amplify influential voices and channels, and engage key communities. AirOps presents these activities as part of helping marketing leaders win AI search.